Sixteen tools appear on the Claude marketplace listing of one plugin for accounting firms that read Ramp data. Among them are `ramp_spend_summary`, `ramp_find_problems`, `ramp_explain_unsynced`, `ramp_find_unsynced_bills`, `list_ramp_entities` and `list_ramp_businesses`. The plugin carrying this set is NumbersGame Ramp, which reports spend totals, runs a problem sweep and shows Ramp bills not yet synced to QuickBooks or Xero with their blockers.